# Porting notes: moving a Python thread helper to Go, PHP or Ruby

Message threads are a beta feature of the Claude Messages API (header `message-threads-2026-08-12`). The server keeps a conversation for a short time, so later requests carry only the new messages. A Python service built on `client.beta.messages.thread(...)` and `thread.send(...)` can be ported without a redesign, because the SDK thread helper acts the same way in Python, TypeScript, C#, Go, Java, PHP and Ruby. Only the spelling changes.

| SDK | Minimum release | Create the helper | Send a turn |
| --- | --- | --- | --- |
| Go | v2.2.0 | `client.Beta.Messages.NewThread(anthropic.BetaMessageThreadCreateParams{...})` | `thread.Send(ctx, anthropic.BetaMessageThreadSendParams{...})` |
| PHP | 1.2.0 | `$client->beta->messages->thread(...)` | `$thread->send([...])` |
| Ruby | 2.2.0 | `client.beta.messages.thread(...)` | `thread.send_message({...})` |

Ruby is the easy one to get wrong. A line-by-line translation of the Python code produces `send`, but the Ruby helper's method is `send_message`. Go takes a `ctx` argument on each turn and uses separate parameter types for creating and sending.

The helper's other abilities come along in the port: streaming a turn, `append`, `update`, `fork`, `params`, a tool runner on the thread, and structured output.

Check the error setting while porting. Python code that passes `unsupported_request_behavior="continue_unthreaded"` never has to handle `thread_unsupported_request`, because the helper responds to that error by sending the turn, and all turns after it, without `thread`. The option is spelled differently in each language (TypeScript uses `unsupportedRequestBehavior: "continue_unthreaded"`). A port that drops the option gets the default behavior, in which `thread_unsupported_request` is raised to the application. The default also passes `thread_fingerprint_mismatch` to the caller. That 400 comes from changing a fixed field such as `model` in the middle of a thread.